**Q: Users type `ultracode` in my chat UI, which forwards to the TypeScript Agent SDK, but the keyword isn't accepted. Normal prompts work fine. What's missing?**

A: Most likely the message has no `origin`. When your application forwards what the user typed as a user message, mark it as direct human input on the `SDKUserMessage`:

```typescript
origin: { kind: "human" }
```

Without that `origin`, Claude still reads the message as the user's, which explains why ordinary prompts behave normally. Checks that require a human-typed prompt, such as the `ultracode` workflow keyword, don't accept the message, though. The value belongs to `SDKMessageOrigin`, the type for a user-role message's provenance, and `human` is meant for what the user typed.